**Where to spend effort when defining tools for Claude**

Wording that spells out a tool's function, its right and wrong uses, the meaning and effect of each parameter, and its caveats does more for tool performance on the Claude API than anything else. That wording lives in the `description` field of the tool definition. The example for `get_stock_price` includes its limits as well as its purpose:

```json
{
  "description": "Retrieves the current stock price for a given ticker symbol. The ticker symbol must be a valid symbol for a publicly traded company on a major US stock exchange like NYSE or NASDAQ. The tool will return the latest trade price in USD. It should be used when the user asks about the current or most recent price of a specific stock. It will not provide any other information about the stock or company."
}
```